A revenue operations manager has installed Anthropic's Data Analyst plugin and is unsure what to type. This week he needs to teach Claude about the company database from nothing; next month he expects to add what the sales team knows about renewals.

The plugin's data-context-extractor skill lists trigger phrases for each of its two modes. To start from scratch in Bootstrap Mode, he can write "Create a data context skill", "Set up data analysis for our warehouse" or "Generate a data skill for [company]", filling in the company name. "Help me create a skill for our database" is also listed. To extend an existing skill in Iteration Mode, the triggers include "Add context about [domain]", "The skill needs more info about [topic]" and "Improve the [domain] reference". Next month, "Add context about renewals" would fit the first of those patterns.